**Q: Am I right that the Windsor.ai plugin for Claude only reads marketing platforms? I'd like to see store and accounting numbers too.**

That is mistaken, because the Windsor.ai plugin reaches beyond ad and social platforms. Its listing in the Claude marketplace includes the ecommerce sources Shopify and Amazon Seller Central among the data that can be queried, along with Klaviyo, HubSpot, Salesforce and GoHighLevel. Stripe and QuickBooks cover payments and accounting, and BigQuery, a data warehouse, is also named. The listing's own example of a cross-channel question sets ad spend from Meta Ads and Google Ads against revenue from Shopify or HubSpot.